Priya leads a small engineering team at a logistics company whose infrastructure already runs on Google Cloud. Her manager wants an assistant inside the dispatch tool, and she needs one structured resource that takes the team from first setup to production. The Claude Academy course "Claude on Google Cloud" fits this goal. It is about working with Anthropic models through Google Cloud's Agent Platform, and it covers setup, prompting, tool use, retrieval augmented generation (RAG), agents and production deployment patterns. Because the course spans that whole range, Priya's team can follow one path instead of collecting separate tutorials. She can find it at https://academy.claude.com/courses/claude-with-google-cloud-s-vertex-ai.